**`history.md` in a matter workspace**

`history.md` is the event log for one matter (client engagement) in the matter-workspace skill of Anthropic's employment-legal plugin, from the claude-for-legal repository. It is append-only, with the most recent entry at the top. A new log is seeded with one dated entry:

```markdown
## [YYYY-MM-DD] — Matter opened

Intake completed. Slug: `[slug]`. Status: active.
```

That first entry can also carry initial context worth preserving beyond what `matter.md`, the matter's descriptive file, already holds.